**My script pulls values out of the Claude Code login URL. After an update the link is tiny. Is the long form gone for good?**

No, it is still available. Claude Code 2.1.330 made the claude.ai sign-in link much shorter in three places: `/login`, `claude auth login` and `claude setup-token`. The same release added an environment variable that prints the full link instead:

```bash
CLAUDE_CODE_FULL_SIGN_IN_LINK=1 claude auth login
```

The variable was added for two cases. One is yours, a script that reads values from the link. The other is when the short link shows an error. In either situation, set `CLAUDE_CODE_FULL_SIGN_IN_LINK=1` to get the complete sign-in link.